An IT administrator at a library wants a mouse-only agent for the catalog kiosks. She switches off everything that looks like keyboard input and assumes that no key can now be pressed.

With the beta computer toolset (`computer_toolset_20260801`) of the Anthropic Python SDK, that assumption is wrong. Turning off `type`, `key` and `hold_key` does not stop key presses, because click, scroll and drag calls carry a `text` value that still reaches her driver and can press any key. The fix is a `confirm` callback, which is asked before each call and approves only by returning `True`. It should ask about any call that has `text`:

```py
import json
from anthropic.tools.computer import BetaComputerConfirmContext

def confirm(context: BetaComputerConfirmContext) -> bool:
    if context.member not in {"type", "key", "hold_key"} and not getattr(context.input, "text", None):
        return True
    return ask_user(f"Allow {context.member}?\n{json.dumps(context.input.to_dict(), indent=2)}")
```

Here `context.member` is the tool name and `ask_user` is her own prompt function.